Unattended publishing is unverified, according to `live-dashboard.md` in the Claude for Manufacturing plugin. It has not been tested whether a session started by a schedule, with nobody watching, can publish and update artifacts. Until that test is done, a scheduled pulse run checks for the publish tools like any other run and falls back when they are absent. Skills are told never to claim a scheduled run published anything, since only the run's own tool results say what happened.